**We have five workspaces. Do we need Access Transparency enabled five separate times?**

Not if Anthropic enables it at the organization level. When Anthropic turns on Access Transparency for your organization, all workspaces are covered, so all five would be in scope for records of Anthropic personnel viewing covered content. The picture changes when Access Transparency is on for only some workspaces. If two of your five have it, the other three get no records. An absence of `anthropic_access` activities for those three in the Compliance API Activity Feed would then reflect missing coverage, and it would tell you nothing about whether access took place.